Condensing a folder of research into a one-page brief, summarizing last week's Slack and Linear activity as a status update, and bringing figures from PDFs into a forecast model are all jobs suited to Claude Cowork. They draw on files or connected services, which Cowork reads before working through the steps and saving the outcome where the user can open it.